A timeout report lands with a developer at a ferry operator: staff asked Claude for tomorrow's crew rota, which lives on an internal server, and she wants to know every leg the call travels.

Her company uses an MCP tunnel in Claude Enterprise, which protects traffic between Anthropic and the tunnel stack in the company's network. An MCP (Model Context Protocol) server is the service offering the tools, and the data makes three hops on each use:

1. **Member's app to Anthropic.** Tool arguments and results go through Anthropic's content delivery network (CDN), as any Claude request or response does.
2. **Anthropic to the company's proxy.** The request crosses the CDN and arrives over the tunnel client's connection.
3. **Proxy to MCP server.** The proxy decrypts the request and forwards it along a route, unencrypted if the route is `http://`.